**Comparing three organizations' write access to Claude Tag Bundles**

The Claude Tag API, in beta and limited to Claude Enterprise organizations, refuses some Bundle changes according to how the organization is set up. A Bundle holds instructions, repositories, plugins, credentials, and domain entries. Consider three organizations that differ in their relation to a customer-managed encryption key (CMEK).

*Organization A is approved for CMEK.* Adding a repository returns `400` `cmek_not_ruled_out`, the same answer given when Anthropic cannot rule out such a key. Replacing the list with a shorter one is allowed. In that respect A behaves like an organization storing data outside the US, or one not enabled to run Claude's sessions in the cloud: all can remove, and all might be unable to put the item back.

*Organization B uses CMEK.* Its additions can end in any of three ways: `403` `compliance_configuration_restricted`, `400` `cmek_operation_unsupported`, or `400` `cmek_not_ruled_out`. A request that only removes can return `403`.

*Organization C uses CMEK and also has a restricted compliance configuration,* such as zero data retention. When several restrictions match, the first one sets the response, and compliance is checked ahead of CMEK and data location. C's additions therefore return `403` `compliance_configuration_restricted`.

Now each organization tries to narrow a credential by updating it. All three are refused, each with its own response for adding, because an update to a credential or domain entry counts as an add even when it reduces access. Deleting the credential isn't prevented by these restrictions, though B and C, which use CMEK, can receive a `403`.